**OneSignal plugin: overview**

The OneSignal plugin is listed in the Claude plugin marketplace on claude.com and is described there as "OneSignal onboarding for coding agents." It is used from Claude Code on the developer's own app and covers three jobs. It installs the OneSignal SDK, it sets up the push credentials, and it verifies that a real notification reaches the developer's device.